**`BetaManagedAgentsMCPToolsetDefaultConfigParams`**

`BetaManagedAgentsMCPToolsetDefaultConfigParams` sets the default configuration for all tools from an MCP server in the beta Claude Managed Agents API. Its optional `enabled` field says whether tools are enabled by default, and it defaults to true if not specified. The optional `permission_policy` field is the default permission policy for tools from that server. `BetaManagedAgentsMCPToolsetDefaultConfig` is the resolved form.

```
BetaManagedAgentsMCPToolsetDefaultConfigParams object
  enabled: optional boolean or null
  permission_policy: optional BetaManagedAgentsAlwaysAllowPolicy
    or BetaManagedAgentsAlwaysAskPolicy
    or BetaManagedAgentsAutoPolicy or null
```